Sending an eval sample sequentially and leaving the first request out of the cost figures is the correct way to measure a newly added prompt cache on the Claude API. The opening request is the one that populates the cache, and without this procedure the 1.25x writes outweigh the savings in the result. A developer could then revert a change that actually reduces spend. The condition that the procedure creates is a warm cache.